A new hire on a concert-ticketing team has been given an API key in an environment variable and worries that his first sync will create the Claude agent in the wrong workspace.

The plan that `ant apply` (CLI 1.30.0 or later) prints in an interactive terminal answers that before anything happens. A first run states that the lockfile is missing and names the credentials, host, organization and workspace:

```text
First apply  ./claude-lock.json does not exist yet and will be created

Resources will be created with
  credentials   API key (ANTHROPIC_API_KEY)
  host          api.anthropic.com
  organization  1b0c2a4d-6c1f-4f0e-9a57-2e8d1c3b4a5f
  workspace     wrkspc_01JwQvzr7rXLA5AGx3HKfFUJ
```

If the workspace is wrong, he answers `n`. If he answers `y`, the command prints each file's status with the new resource ID and saves the state to the lockfile:

```text
+ ./agents/summarizer.md  created    agent_011CYm1BLqPXpQRk5khsSXrs

Resources  + 1 created

State written to ./claude-lock.json
```